**Can someone show me a well-sized self-description for a researcher prompting Claude?**

Claude Academy's AI Fluency for Scientists (beta) course rates this one as just right:

```
I'm a postdoc in an academic lab and my work focuses on why breast tumors stop responding to hormone therapy, using patient-derived organoids and live imaging.
```

It carries three pieces: the question (why breast tumors stop responding to hormone therapy), the model system (patient-derived organoids) and the method (live imaging). That is enough for Claude to judge what is relevant, and it still leaves room for Claude to find something the postdoc wouldn't have searched for. To adapt it, swap in your own question, model system and method.